**Briefing: the webinar "Advancing Claude for Financial Services"**

*What it is.* "Advancing Claude for Financial Services" is a webinar on claude.com, listed as on demand. Anthropic presents it as a look at how leading financial services institutions are transforming their operations with Claude. The program pairs product demonstrations with remarks from financial services industry leaders, who speak about how they are driving AI transformation at scale.

*What it demonstrates.* The live demonstrations cover three capabilities:

1. Real-time market intelligence
2. Native Excel workflows
3. Autonomous execution capabilities

According to Anthropic's description, viewers see Claude's specialized financial intelligence and capabilities in action, applied to actual challenges that teams across the industry face.

*Who it is for.* The webinar addresses two groups. One is people who are evaluating AI for their team, and the other is people who are scaling existing deployments.

*What Anthropic says viewers gain.* Anthropic states that both groups will leave with practical insights on achieving measurable outcomes in four areas of work:

- Deal execution
- Investment analysis
- Risk management
- Operational efficiency

The two lists describe different things. The three items in the first are what the webinar shows on screen, while the four in the second are the business areas in which Anthropic says its insights apply.